Claude for Microsoft 365 works inside Excel, PowerPoint, and Word. Anthropic's guide "The AI investment firm" says that it builds and edits models while keeping formula relationships intact, cites the cells behind its answers, and traces errors to their root cause. When an analyst moves from the model to a memo or a deck, Claude keeps the context.